**One C# file calling both `client.Messages` and `client.Beta.Messages`**

Consider a service class that makes an ordinary Claude API call in one method and a beta call in another. Each path needs its own `MessageCreateParams`, and importing both namespaces plainly makes the name ambiguous. The Anthropic C# SDK types can coexist if the beta namespace is imported as usual, so that the bare name means the beta class, and the other namespace is given a short alias. That alias is `NonBeta`.

```csharp
using Anthropic.Models.Beta.Messages;
using NonBeta = Anthropic.Models.Messages;

async Task Ordinary(NonBeta.MessageCreateParams p) => await client.Messages.Create(p);
async Task Beta(MessageCreateParams p) => await client.Beta.Messages.Create(p);
```